**Two lists of people to review before running 0.20.0**

People who previously seemed low-risk can affect more on self-hosted Claude Managed Agents 0.20.0. Start with the committers to Git repositories used in sessions, since agents on this release are told to follow skills found in a repository's `.claude/skills`. Then consider impersonation: where a service relies on session metadata in headers or agent tokens, someone able to set that metadata can appear to be another person. That ability belongs to the `developer` role, which should go only to trusted people.